After editing his agent's instructions, Daniel, who compiles weekly market summaries, wants to rerun last month's task on the original instructions for comparison. He needs a way to start a single run and choose which revision it uses.

In Claude Managed Agents, one run is a session. Its sandbox is provisioned at creation, and work starts on the first event. A session is created with `POST /v1/sessions`, taking `agent`, `environment_id`, `title`, and optionally `vault_ids` and `resources` (memory_store, file or github_repository). The `ant` command-line form is:

```bash
ant beta:sessions create --agent "$AGENT_ID" --environment-id "$ENV_ID" --title "first run"
```

Agents are versioned, and passing `agent` as a plain string uses the latest version. To run the original instead, Daniel pins it in the request body:

```json
"agent": {"type":"agent","id":"...","version":1}
```